`skipAuth` in TypeScript and PHP, `skip_auth` in Python, is the setting that stops the SDK client for Claude Models on Google Cloud (Anthropic managed) from sending an `Authorization` header. It is meant for requests routed through a proxy that attaches the token for you. Go spells it `SkipAuth`, Java `.skipAuth()`, C# `GoogleCloudClientOptions.SkipAuth`, and Rust `.auth(Auth::None)`. It can't be combined with credential options such as a token provider or a Google credentials object.